`https://platform.claude.com/docs/en/test-and-evaluate/strengthen-guardrails/reduce-latency.md` leads to the Claude Platform Reduce Latency page. Two things are on it: a list of ways to reduce latency, and an explanation of how latency should be measured. The page sits under the `test-and-evaluate/strengthen-guardrails` path, and its `.md` URL returns Markdown to `curl` or a web fetch tool.